The native Claude Platform, Claude Platform on AWS, Amazon Bedrock, and Claude on Google Cloud were the places where companies could offer zero data retention to eligible customers in public beta on December 17, 2026, with Microsoft Foundry support said by Anthropic to be coming soon. Deployment through consulting partners such as Accenture, KPMG, and PwC is another route. The offering available through these channels is Anthropic's Enterprise Frontier Safeguards (EFS).